**Decision guide: licensing choices that GPLv3 describes for an author**

The GNU General Public License v3.0 (GPLv3), reproduced in the THIRD_PARTY_NOTICES.md file of the anthropics/skills repository, spells out the results of several choices an author makes when releasing a program.

**Is the program a subroutine library that proprietary applications should be able to link with?** The license's appendix states that the GNU General Public License does not permit incorporating your program into proprietary programs. An author who wants to allow such linking is told to use the GNU Lesser General Public License instead, but first to read https://www.gnu.org/licenses/why-not-lgpl.html.

**Should licensees be able to move to later versions?** Section 14 makes the answer depend on what the program specifies:

- With a numbered version plus "or any later version", licensees may follow that version or any later one published by the Free Software Foundation.
- With no version number at all, licensees may pick any version the Foundation has ever published.
- With a proxy named to decide on future versions, licensees are permanently authorized to choose a version for the program once the proxy publicly states its acceptance of that version.

**What does the sample notice choose?** The appendix's template takes the first option. After a line for the program's name and a brief idea of what it does, and a copyright line with year and author, it reads:

```
This program is free software: you can redistribute it and/or modify it under the terms of the GNU General Public License as published by the Free Software Foundation, either version 3 of the License, or (at your option) any later version.
```

The template then disclaims warranty and directs anyone who did not receive a copy of the license to https://www.gnu.org/licenses/.